**The Claude Code HIPAA configuration**

The HIPAA configuration of Claude Code is for Claude for Enterprise organizations that have HIPAA enabled. It changes which features are available: some Claude Code features are turned off, and others are off by default. Sessions that go through a gateway placed between developers and the API provider aren't eligible for the HIPAA configuration.